# Which Claude model for which job: Pressmaster's split

Pressmaster turns interviews with founders and executives into published content. In Anthropic's case study, the company described a split-model approach, meaning that it routed different kinds of work to different Claude models. Its division can be read as two questions about a task.

**Is the task ordinary content generation or the reasoning around it?** Pressmaster sent the bulk of this work to Claude Sonnet 4.6. CEO and co-founder Raoul Plickat's reason was that "it provides a strong balance between quality, speed, and cost efficiency, and it performs extremely well in creative and narrative contexts."

**Is structured analysis under complexity the constraint?** These heavier reasoning tasks went to Claude Opus 4.6. The examples named are research agents and workflows that combine multiple datasets.

**The earlier decision: why Claude at all?** Pressmaster's product depends on output that reads as authentically human, so the case study says content quality outweighed every other consideration. The company started with Claude models in 2023, before API access was available, and Plickat said the team noticed something unique in content quality and depth even then. In his words, "It gave us a level of confidence in AI-generated content that we had not experienced with other models at the time."

His summary of the company's position was that it primarily uses Claude for content creation "because it consistently produces outputs that feel closer to human reasoning and expression." He singled out depth, structure and nuance as the qualities suiting it to thought leadership and long-form material. These assessments are Plickat's own, drawn from Pressmaster's experience.